**Q: Our firm keeps everything in NetDocuments, and I'm tired of downloading files just to ask Claude about them. Is there any way to let Claude reach into the repository itself?**

There is. The Claude marketplace lists a NetDocuments plugin at claude.com/marketplace/plugins/netdocuments, with the tagline "Securely access your documents in NetDocuments". According to that listing, the plugin lets you search your NetDocuments repository and retrieve documents from it directly from Claude, so the lookup happens inside Claude instead of through a separate download step. The description of the access as secure is the listing's own claim. The listing page carries an "Add to Claude" button, which opens in a new tab.